**I assumed a Bundle's blocked domains and its service credentials were one thing with one set of rules. Are they?**

They're separate. In the Claude Tag API, the beta API that Claude Enterprise organizations use to control what Claude can access in Slack, credentials have their own endpoints and domains have theirs.

Each also has its own shape. Credentials come in types and have limits. Domains use match fields and have limits too. What they share is the Claude Tag Bundle, a named set of access to your tools that attaches to a Slack channel or workspace: the API changes both a Bundle's service credentials and its allowed or blocked domains. Making those changes takes a key with the `write:claude_tag` scope in addition to `read:claude_tag`.